**Q: I'm checking Anthropic webhook signatures myself for the Linear × Claude Managed Agents bridge, and `X-Webhook-Signature` is never on the request. The docs do say that's the header, right?**

They do, but the request carries different names. According to the setup guide (`skill.md`) for the Linear bridge in anthropics/claude-quickstarts, the docs say `X-Webhook-Signature`, while the wire follows the Standard Webhooks spec and uses three headers:

```
Webhook-Signature
Webhook-Id
Webhook-Timestamp
```

The guide notes that the SDK's `webhooks.unwrap()` handles this, so code that verifies through it is unaffected by the mismatch. The difference only matters when you verify signatures by hand, as you are doing. In that case, read the three header names above.